After a reorganization, Fatima, an engineering manager whose company uses Claude's Enterprise plan, no longer remembers who can get into the onboarding workspace that she created. One colleague has taken over its upkeep, and another has moved to a different department.

The sharing menu of her classic Claude project handles all three jobs. It lists every current member with their permission level, either "Can view" or "Can edit." To promote the colleague who now maintains the material, Fatima opens the menu and selects the new role for that member.

For the person who moved on, she clicks that member's current role and selects "Remove access," an action open to her as the project creator. Project sharing of this kind exists on Team and Enterprise plans.